**Q: Am I right that publishing through the StoreConnect Agent Skills plugin requires a person to approve the change before it is submitted?**

Yes, that holds for the `/sc-publish` command. In the StoreConnect Agent Skills plugin for Claude, `/sc-publish` publishes one staged change, and it follows this order:

1. Review.
2. Explicit human approval.
3. Submit.
4. Verify live.

Approval by a person comes after the review and before submission, and the last step checks the change once it is live. The command's stated scope is a single staged change. For deployment planning and cache rules, its description directs you to load the `storeconnect-sync-deploy` skill.